**Getting rid of a custom connector on Free, Pro, Max, or Ultra**

People on a Free, Pro, Max, or Ultra plan who no longer want a remote MCP server connected to Claude can delete the custom connector from their account themselves. The starting point is claude.ai/customize/connectors/yours, the page listing your connectors. After picking the connector there, open the three-dot menu; the command you need is **Remove**, followed by a confirmation.